**Bundling srt with a working Java agent**

A bundler that repackages Anthropic Sandbox Runtime (srt) can keep proxy support for JVM tools by setting `javaAgentJarPath` to its own copy of the agent jar. A missing jar means that `JAVA_TOOL_OPTIONS`, the variable through which the agent is injected, is not touched, so JVMs act as they did before. A copy can be built from `vendor/java-proxy-agent-src/` on a machine with JDK 17 or later:

```bash
npm run build:java-agent
```

The npm package already contains the jar built by the release workflow, at `vendor/java-proxy-agent/srt-proxy-agent.jar`.